**Planning for fallback in a turn made of several requests**

Only the opening request of a turn can fall back on the server when the Claude SDK resumes that turn automatically; the resuming requests that follow can't. Moving fallback into the client doesn't help. The SDK's fallback middleware answers with an error when a request has Resumable Messages (beta) enabled, and it can't be used with automatic resuming either. That leaves server-side fallback, where available, as the option for resumable requests.